**Glossary of waiting and stopping terms for Claude async tool loops**

The entries describe Anthropic's Python tutorial program, which calls the Claude Messages API directly with `claude-opus-5-6`, because the SDK's tool runner doesn't support async tools. Only some models support async tools.

**Running result.** The immediate answer to a slow tool call whose work continues in the background.

**Late result.** A result for such a call that goes out in a later message.

**Progress update.** New output from a call that hasn't finished. Its `status` matches that of the call's first running result, so code that stores results needs some other signal to separate the two. The tutorial sends none: its code for waiting and collecting reacts only to finished calls and must learn to handle new output first. If the results helper skips an update, the output is kept and no request is sent.

**Hold.** Leaving Claude's `wait` call unanswered until a running call finishes or time runs out. `MAX_WAIT_SECONDS = 600` caps one wait.

**Idle limit.** The longest pause after Claude ends its turn with a call still running, set by `MAX_IDLE_SECONDS = 1800`. The program picked both numbers for itself. An application should make the idle limit exceed the duration of its slowest tool.

**Cleanup.** The step that runs whenever the loop stops, including after a failed request or an error during a wait. It puts final results that were never sent into `messages`, the conversation history. It also halts the work behind every running call and closes each call there with a `failed` result.

**Stopped call.** A call that cleanup closed. Its `tool_result` carries `"status": "failed"`, and its content is the package name followed by `: This tool call was stopped before it finished. Its outcome is unknown.` The wording makes no claim about whether the work succeeded.